Rafael's infrastructure team has its update bot open everything as a draft so that nothing looks mergeable too early. The checks on one draft failed overnight, and Claude did nothing about it.

Drafts are treated separately by PR Steward, the Claude feature that attempts to fix failing checks on pull requests. It doesn't start by itself on a listed bot's draft unless the repository's **Steward** option is **On (including drafts)**. Someone with the Owner role or the Claude Ship Admin permission can select that under **Organization settings > Claude Ship** by clicking **Edit** beside the repository.

If the team stays on **On**, Rafael marks the draft ready for review. Because this draft's checks have already failed, he also comments `@claude steward` on it, using an account with write access.